**Ask before overspending, offer before quitting**

Whoever owns the budget makes the call at the spending limit of a cost-guarded improvement loop on a Claude-powered app. A round that would push spend over the limit needs that person's approval in advance. If the limit arrives while the held-out test score is clearly still going up, the loop should not simply halt; continuing is put forward as a choice. Eval hill-climbing thus treats the budget ceiling as a decision point, neither a hard wall nor a number to disregard.